**Is listing the skill enough, or do I need a tool too?**

*New to this. I put the `xlsx` Skill in `container` and figured Claude would handle the rest. Can I leave `tools` empty?*

No, `tools` has to contain the code execution tool. A Claude API request that uses Skills must include it, a requirement the Claude Cookbook Skills tutorial of October 14, 2025 flags with a warning. A Skill supplies instructions, scripts and resources, while code execution is what Claude uses to actually create the file. In the Anthropic Python SDK, add this argument to your `client.beta.messages.create()` call (Skills run on the beta API):

```python
tools=[{"type": "code_execution_20250825", "name": "code_execution"}]
```

Code execution is also a beta feature, so `code-execution-2025-08-25` belongs in the `betas` parameter alongside `skills-2025-10-02`.